A DAO treasurer, Ingrid, holds ETH in the same wallet on both Ethereum and Arbitrum. ETH has no contract address to compare, so she asks how each amount finds its right counterpart when TRES Finance is checked against DeBank.

For native tokens (those with no contract), the tres-asset-balance-validation skill in the TRES Finance plugin for Claude Code matches on two things together: `asset.symbol`, case-insensitive, and a DeBank `chain` that matches the TRES platform for that balance row. Ingrid's Ethereum row pairs with DeBank's `eth` entry, and her Arbitrum row pairs with the `arb` entry.

Symbol-only matching exists as a last resort. The skill falls back to it when a TRES native token balance cannot be matched to any specific DeBank chain entry. That fallback handles edge cases where TRES or DeBank uses a different chain label.